**Review comments on a deployment README for a Claude service on Google Cloud**

A pull request added these lines to the README of a service that calls Claude. The team's original organization has zero data retention (ZDR, in its Legacy ZDR form), which stops prompts and responses from being stored at rest after the response returns, except where needed to comply with law or combat misuse.

```text
1. We run on Google Cloud, so Anthropic's retention terms never apply.
2. The new staging org inherits ZDR from our main org.
3. To get ZDR for direct Claude API calls, ask our cloud provider.
```

**Line 1.** Please say which Google Cloud offering the service uses, since the answer turns on the data processor. With Claude Models on Google Cloud (Anthropic managed), Anthropic processes the data, and the retention policy is identical to the first-party Claude API's. ZDR can be requested on that offering, and HIPAA readiness (retention with safeguards for protected health information) is available too, under the requirements documented for that platform. The cloud provider is the processor on Claude Models on Google Cloud (Google managed), just as it is on Amazon Bedrock, so pointing readers to the provider's policies is right for those routes.

**Line 2.** Nothing is inherited. ZDR is set per organization, and an organization created later under the same account does not receive it automatically. Suggested text: "The staging org has ZDR only after our Anthropic account team enables it for that org."

**Line 3.** The contact is wrong. Requests for ZDR on the first-party Claude API go to the Anthropic sales team, at claude.com/contact-sales.